Priya has just taken over a sales organization with several different jobs in it. Some of her people prospect, some close, and some look after existing customers. Before suggesting a Claude plugin to them, she wants to know whether it was built for one of those roles or for all of them.

The Actively plugin in the Claude marketplace names its audience directly. It is designed for SDRs (sales development representatives), AEs (account executives), AMs (account managers) and revenue leaders who need deep, contextual account knowledge directly inside Claude. That list covers her three groups and Priya herself as a revenue leader.

Actively's listing also gives the span of work it has in mind, running from meeting prep and deal strategy to territory prioritization. The account knowledge comes from Actively AI's always-on per-account agents, which the plugin makes accessible in Claude.